Seeing `system_changed` in a Claude API cache diagnostics result means the `system` parameter differs from that of the previous request. The typical cause is a per-request value, such as a timestamp or request ID, interpolated into the system prompt. The fix has two halves: keep the system prompt as a byte-stable constant, and move the changing value into the `user` message about to be sent.

```python
SYSTEM = "You are an AI assistant analyzing a large document. <document>...</document>"

# request_id is the application's own per-request value
messages.append(
    {"role": "user", "content": f"Request {request_id}: summarize section 2."}
)
```